Managing a to-do list in a Titan business account is something Claude does with four tools named for tasks. Two have names for making changes, `createTask` and `completeTask`, and two have names beginning with "get", `getTaskList` and `getCompletedTasks`. The four are part of the tool list for Titan Email, the Claude marketplace plugin whose Titan MCP integration connects Claude to the account.